Claude Cowork can be used on Team and Enterprise plans. Cowork is Anthropic's way to collaborate with Claude on shared workspaces and long-running tasks, and the Claude Help Center gives its use on those two plans a dedicated article. Both plans are named together, so Team customers and Enterprise customers alike can work with Cowork.